A scheduled or bulk job on the Claude API should open at a low rate and space its requests evenly, because sending everything at once can look like a sharp rise in usage. If 429 errors appear for that reason, pause for the `retry-after` header's number of seconds or longer, settle at a traffic level that succeeds, then add at most one step (the permitted per-minute increase) each minute. These practices address the ramp limit, the cap on how fast token usage on a model grows.